The environment setup in the Claude Cookbook recipe "Note-saving tool with Pydantic and Anthropic tool use" (April 12, 2024) installs three requirements: `anthropic`, `pydantic` and `'pydantic[email]'`. It then imports the client class from the Anthropic Python SDK, imports `BaseModel`, `EmailStr` and `Field` from Pydantic, creates the Claude API client, and stores the model name `claude-opus-5-5` in a constant.

```python
%pip install anthropic pydantic 'pydantic[email]'

from anthropic import Anthropic
from pydantic import BaseModel, EmailStr, Field

client = Anthropic()
MODEL_NAME = "claude-opus-5-5"
```